The gotchas file of the social-content-engine skill, in Anthropic's small-business plugin, names voice fidelity as the skill's stated adoption barrier. Voice fidelity means captions that sound like the owner. By the file's account, owners do not give up on the skill over wrong graphics; they give up when a caption sounds like a brand account instead of like them. A shared voice profile addresses this, so that a correction the owner makes once holds across every skill.